**I assumed my first try at charging Claude API requests to a customer's organization has to involve a real customer. Is that right?**

No. Anthropic's guide "Link and bill a customer" starts with a test customer. It covers Linked billing on Claude Platform, where a customer links their Claude organization to your OAuth app and you bill requests to that organization:

https://platform.claude.com/docs/en/manage-claude/oauth-apps/linked-billing/link-and-bill-a-customer

Watch one detail while testing. If you remove the test user who approved a connection from your app's **Test users** list, that connection ends, and Anthropic sends the customer no email about it.

Linked billing is a beta feature on the Claude API. Only requests that send `billing_policy` need the beta header `user-profiles-billing-2026-10-01`. As a Beta Service, Claude Platform OAuth might not be suitable for production use.